Developers working in a large codebase need ways to find code, move through it, understand it and automate changes across it. Tools for those jobs come from a small North American software company that works in code intelligence and puts emphasis on open-source sustainability and on engaging with its community. That company is Sourcegraph, which Anthropic profiled in a Claude Enterprise case study.